Owen's readiness test failed on two of the Linux machines at his architecture firm, one a hardened server and one a newer Ubuntu desktop. He was about to write both off as unable to contain Claude's shell commands.

The test was whether `bubblewrap` starts, which the Claude Desktop Code session sandbox depends on:

```bash
bwrap --unshare-user --unshare-net --dev-bind / / /bin/true
echo $?
```

Two causes of a failure can be removed. The first is that user namespaces aren't allowed, for example where `user.max_user_namespaces` is `0`; Owen can allow them. The second is AppArmor, on Ubuntu 24.04 and later; on Ubuntu 24.04, adding an AppArmor profile for bubblewrap allows the sandbox.

After removing the cause, he runs the check again. Until every run on a machine exits with status 0, he doesn't install `socat`, the second package the sandbox needs.